**City names with accents no longer match in my Claude tool handler**

*Newer Claude model, Python backend. My equality check on the serialized tool input misses "Montréal" now. Cause?*

Unicode and forward-slash escaping differs between Claude model versions, so comparing strings against serialized tool input can start failing on a newer model. An accented letter may be written literally or as an escape sequence, and those are different strings until they are decoded. Parse the input, then compare the field:

```python
import json

raw = '{"city": "Montr\\u00e9al"}'

print(raw == '{"city": "Montréal"}')          # False
print(json.loads(raw)["city"] == "Montréal")  # True
```

The JavaScript equivalent is `JSON.parse()`. Remove any other raw string matching from your Claude API tool code too, since values containing slashes are exposed to the same failure.